A museum's web developer uses the Claude API to build a timeline page for a dinosaur exhibit. He pictures eras sliding into view and fossils that visitors can click, but his prompt, carried over from an earlier Claude generation, only asks for "a timeline page."

With current Claude models, including Claude 4.6 and later models and Claude Haiku 4.5, specific features should be requested explicitly. Animations and interactive elements are the typical case: a developer who wants them asks for them in the prompt. His revised version names both:

```text
Build a timeline page for the dinosaur exhibit. Animate each era so it slides in on scroll. Make every fossil image clickable, opening a panel with its description.
```

The motion and the click behavior are now stated requirements of the task.